To let an organization's endpoint deny covered file uploads in claude.ai before Claude stores them, someone with the Owner role has to enable the feature, because it starts off by default. On Claude Enterprise, the Owner opens Organization settings, goes to Data and privacy, and then to Inference hooks. The setting to turn on there is Check files, which activates the beta file checks for Inference hooks.